**Assistant and user messages in a Claude API tool loop**

Assistant messages and user messages have fixed jobs in a tool-use loop on the Claude API. An assistant message holds Claude's response, which is added to the conversation history after each call. A user message carries the tool results, the output of the tools your application ran, back to Claude. In Python, two helper functions of your own can append them to the `messages` history:

```python
add_assistant_message(messages, response)
add_user_message(messages, tool_results)
```